**I've written the CMEK key policy for Claude and I'd like to skip the AWS console wizard. Can I do it from the terminal?**

The AWS CLI creates the key in one command. Save your policy for customer-managed encryption keys (CMEK) as `key-policy.json`, with your AWS account ID and Anthropic organization ID filled in, then run:

```bash
aws kms create-key \
  --region <REGION> \
  --description "Anthropic CMEK" \
  --key-usage ENCRYPT_DECRYPT \
  --policy file://key-policy.json
```

Replace `<REGION>` with the key's region. Any AWS commercial region works, and `us-east-2` gives the lowest latency.

In the output, copy `KeyMetadata.Arn`. That value is the key's ARN, and the person who adds the key in Claude Platform or Claude Enterprise needs it.